**Q: We deploy to staging daily and Claude Code's auto mode classifier blocks it under a policy name. How do I permit it going forward without losing the built-in rules?**

Describe the action in an `autoMode.allow` entry, placed in settings that the classifier reads, usually `~/.claude/settings.json`. Include `"$defaults"` in the `allow` list to keep the built-in rules:

```json
{
  "autoMode": {
    "allow": [
      "$defaults",
      "Deploying `my-app` to staging is allowed"
    ]
  }
}
```

The entry is a plain description of a routine action you want allowed from now on. Add it even if your project's `CLAUDE.md` or auto memory already permits the deploy, because the classifier might not treat those files as your approval. Then ask Claude to retry so the call is checked again.